**A repository's hooks or MCP servers are missing in a project**

Suppose a repository defines servers in `.mcp.json` and hooks, permission rules, or `env` in `.claude/settings.json`, yet a task in a Claude Code project runs without them while still following that repository's `CLAUDE.md`. This is how cloud threads, the project's cloud-hosted worker sessions, are set up. They receive each project repository's `CLAUDE.md` along with the project's repositories, files, instructions, and memory, but those server and settings entries don't carry over. Whatever you configured for Claude Code on your own computer is absent as well. Projects are in public beta.